**`None`, `null` and `undefined` as URL policy values**

`None` passed as `url_policy` in Python, like `null` passed as `urlPolicy` in TypeScript, makes the SDK refuse every `navigate` to a URL in the beta browser toolset. A `None` or `null` read from configuration therefore can't leave URLs unchecked by accident. TypeScript's `undefined` behaves differently: the option stays unset, as if never passed, and no URL is checked. `MyBrowser` is your toolset subclass and `backend` its browser controller.

```typescript
new MyBrowser(backend, { urlPolicy: null });      // refuses every navigate to a URL
new MyBrowser(backend, { urlPolicy: undefined }); // unset: no URL is checked
```